**`name` and `title` on an MCP `Prompt`**

`name` and `title` serve different audiences on a `Prompt`, the object describing a prompt or prompt template in the Model Context Protocol (MCP) specification, version 2026-07-28. The required `name` is intended for programmatic or logical use. The optional `title` is intended for UI and end-user contexts, and it is optimized to be human-readable even for people unfamiliar with domain-specific terminology. When no `title` is provided, `name` should be used for display.

```json
{ "name": "code_review", "title": "Request Code Review" }
```